**Three ways an upload ends up with no label list (Inference hooks)**

An AI security server in a Claude Enterprise organization may get no list of Microsoft Purview labels for an upload, and the file frame (file checks, beta) distinguishes why. If the obstacle lies in a file that could carry a label, `sensitivity_labels.type` is `unreadable`. If Anthropic never read the labels or didn't complete the read, it is `not_checked`. Both add a `reason`, set to `null` where no named reason fits. Images, text files, and other kinds that Anthropic doesn't read labels from have no `reason` field and report `not_applicable`.